**Q: What does running agents in parallel buy me, and how is it structured?**

Coverage is the gain. According to Anthropic's article "Building multi-agent systems: When and how to use them" (January 23, 2026), running multiple agents in parallel explores a larger search space than a single agent can cover, and the pattern has proven particularly valuable for search and research tasks. The core implementation has three steps: decompose a question into independent facets, run subagents concurrently, then synthesize the results. Anthropic adds that the primary benefit is thoroughness, not speed. Multi-agent systems often take longer overall than single-agent systems because of the increase in total computation, and they typically consume 3 to 10 times more tokens for equivalent tasks.